# Worked example: from a Glean query to a document's full text

This example follows the two calls that the enterprise-search skill in anthropics/claude-tag-plugins uses to find and read a document. Both are `POST` requests with JSON bodies under `${GLEAN_BASE_URL}/rest/api/v1/`, and both send a bearer token and a JSON content type.

**Step 1: search two apps.** `datasourcesFilter` takes an array and limits results to several apps. For a single app, the string field `datasourceFilter` would serve instead.

```bash
curl -sS "${GLEAN_BASE_URL}/rest/api/v1/search" \
  -H "Authorization: Bearer ${GLEAN_API_TOKEN}" \
  -H "Content-Type: application/json" \
  -d '{
    "query": "vacation policy",
    "pageSize": 5,
    "requestOptions": {
      "facetBucketSize": 10,
      "datasourcesFilter": ["confluence", "gdrive"]
    }
  }' | jq '[.results[] | {title, url, id: .document.id}]'
```

**Step 2: take the ID.** Each result holds a Document object in `document`. Its `id` is the index-wide document ID, the value that `/getdocuments` accepts. Suppose the chosen one is `12345`.

**Step 3: fetch it.** The required `documentSpecs` array gets an `{"id": "..."}` entry, which is preferred over `{"url": "..."}` because only real Glean accepts the latter.

```bash
curl -sS "${GLEAN_BASE_URL}/rest/api/v1/getdocuments" \
  -H "Authorization: Bearer ${GLEAN_API_TOKEN}" \
  -H "Content-Type: application/json" \
  -d '{"documentSpecs": [{"id": "12345"}], "includeFields": ["DOCUMENT_CONTENT"]}' \
 | jq -r '.documents["12345"] |
      if .error then "ERROR: \(.error)"
      else .content.fullTextList | join("\n")
      end'
```

The filter reads `.documents["12345"]` because `documents` is keyed by the requested id or url, and the value is the Document itself with no wrapper. A missing document, or one the caller cannot see, yields an entry with a plain-string `error` instead. Otherwise the segments of `content.fullTextList`, which are in reading order, are joined into the full text.